**So my Managed Agents coordinator is pretty enthusiastic about starting workflow runs. What happens if it tries to open too many at once, and where would I spot that?**

The server refuses the start. Claude Managed Agents (beta) limits the number of open dynamic workflow runs, to 10 by default. A start attempted at that limit produces a `workflow_run.error` event whose `error.type` is `max_workflow_runs_error`. Because no run was created, its `workflow_run_id` is `null`.

That error type shows up only on `workflow_run.error`. You won't find it in `result.error` on `workflow_run.status_ended`, so a client that inspects only end-of-run results misses these refusals. Watch the primary thread's stream, or list the session's events, since workflow run events have no webhooks.